**Checking properties for fire hazards without a site visit**

An insurance company that wants to judge fire risk does not have to send an inspector to every address. Several relevant factors can be evaluated in a high-resolution satellite image: whether branches hang over the home, whether trees are packed closely near it, how dense and how spaced the trees are overall, and whether emergency vehicles would have difficulty getting access. Asking Claude to evaluate those factors in the imagery is the fire risk assessment example that the Claude Academy course "Claude with Amazon Bedrock" uses to show Claude's vision at work.